Hana, a freelance developer, built an assistant for a client's GitHub account. Claude's reply to a repository question came back asking for a tool to be run, her code treated it as the final answer, and nothing further happened.

That reply is a tool use request, which is how Claude responds when it decides it needs a tool in the MCP flow. Acting on it is the job of Hana's server. The server must recognize the request and ask the MCP client, the bridge it holds for talking to tool-providing MCP servers, to execute the tool with the arguments Claude specified. The MCP client then sends a CallToolRequest to the MCP server, naming the tool and passing those arguments. Hana adds a branch that detects tool use requests and hands them to the client.